Dara, a platform engineer at a logistics firm, has a folder of finished files for an internal add-on. She wants her release script to publish it for the company for the first time, with the company as its owner.

The Claude API's organization Plugins resource handles this with Create Plugin:

```
POST /v1/organizations/plugins
```

The request uploads the files of the version. That one call does two things: it creates the Plugin, and it creates the Plugin's first version from the uploaded files. Dara therefore needs no separate step to add version one. The Plugin that results is organization-owned, which matches her goal. The path carries no `{plugin_id}`, since the Plugin is being created by this request. Later releases go to a different endpoint, Create Plugin Version, at `POST /v1/organizations/plugins/{plugin_id}/versions`.